**Q: Is the takeaway of the Era Online session basically "let Claude learn the project before it does the main work"?**

Yes. The Code w/ Claude 2026 session "Era Online: Resurrecting a 1999 MMORPG with Claude Code" presents its lesson as "How front-loading context-building makes Claude dramatically more effective downstream." Front-loading context-building means putting the work of understanding a project at the start, and downstream refers to the later stages that follow from it. In the session's own case, one person let Claude explore Era Online, a 1999 Visual Basic 6 multiplayer online role-playing game, and build its own tools before porting the game to a modern stack. The claim of dramatically greater effectiveness is the session's own.